**Q: My React Native app uses Zoom's Video SDK. If the wrapper package is current, the docs and the native SDKs underneath should all match it, right?**

No, that isn't a safe assumption. The Zoom plugin for Claude, a partner-built plugin in Anthropic's knowledge-work-plugins GitHub repository, has a version-drift troubleshooting guide for React Native in its Video SDK skill. It warns: "React Native wrapper, native Video SDKs, and docs may drift independently." Version drift here means that these three pieces can move out of step with one another. The wrapper can change without the documentation following, and the native SDKs can differ from both. For that reason the guide's upgrade checklist begins by comparing the wrapper package version and its exported type signatures.